**Self-test: running an eval of a Claude-powered application**

An eval sends example inputs through a Claude app and grades the outputs. A pilot is a small first run. Answer each question before reading the response.

**1. The rubric is still under discussion, and a three-case pilot would be cheap. Can it start?**
No. Even a small pilot waits until open design questions are settled and the eval's owner has given an explicit OK for the first paid call. Moving quietly from "let's refine the rubric" to "I ran it" costs trust faster than it costs tokens.

**2. The owner asks what the full run will cost. Is a careful token guess enough?**
It is not, since token guesses are routinely off by 3-10×. The estimate needs at least one measured run: execute it, read `usage`, then multiply. The measurement comes from the pilot, and a survey of historical logs does not replace it.

**3. Which of these is likely a true measurement: `cost_usd` of `$0.00`, `latency_s` of `0.0`, an empty `usage`, or a metric with the same value on every case?**
Almost certainly none of them. All four are signs that something broke in the runner.

**4. The inputs will be sampled from production traffic. When do data-handling questions come up?**
They come before any data is pulled. Questions about retention and about PII (personally identifiable information) are mandatory for production inputs, and asking them after the input file is committed is too late.